Sofia, a backend developer on the Max plan, thinks best while pacing. She would like to talk through a refactor and have the coding session act on what she says, without sitting down to type each request.

Claude Code offers voice calls for this. During a call, Claude answers out loud and passes her requests along to the session. The feature is in beta on Pro, Max, Ultra, and Team plans, and it runs on the web, in Claude Desktop, and on Claude Mobile for iOS and Android. Sofia shouldn't wander too far from her display, though. Permission prompts and plan approvals still appear on screen during a voice call, and she has to answer them there.